Hand-writing bucket permissions is how a developer at a vineyard cooperative starts preparing storage for safeguards on a Claude harvest-planning assistant. After an hour, he is still guessing what access Anthropic needs.

Enterprise Frontier Safeguards (EFS), in beta on Claude Platform, supplies a setup file from the Claude Console for this. A cloud admin runs it, and it creates the bucket, creates a key and grants Anthropic access. The approach applies to both Amazon S3 and Google Cloud Storage.

The remaining work belongs to a different role. An Organization Admin connects the bucket in the Claude Console and turns on EFS for each workspace that should have it. The developer passes the file to the cooperative's cloud admin and lines up an Organization Admin for the Console steps.